**`waypoints/02_sample_size_calculation.json` in the clinical-trial-protocol skill**

The file `waypoints/02_sample_size_calculation.json` holds the sample size calculation results that the Step 4 subskill of Anthropic's clinical-trial-protocol skill works from. Claude is told to use these results throughout Section 9 of the protocol, Statistical Considerations, which is planned at about 600 lines. For Section 9.2, Sample Size Determination, the instruction is stricter: "Use exact values from `waypoints/02_sample_size_calculation.json`." The calculation is performed before Section 9 is generated.